Every 5 minutes, the `issue-poller.yml` workflow checks the GitHub API for approved issues, which is one of four ways that work and data move in or out of riv2025-long-horizon-coding-agent-demo, an archived Anthropic repository. A JSON payload reaches AWS Bedrock AgentCore when `invoke_agent.py` calls `bedrock_agentcore.runtime.invoke_agent()`. State passes through SSM parameters, and results arrive as commits on the `agent-runtime` branch. Together these stand in for a traditional API, because the system that runs the agent, called the harness, has no HTTP endpoints of its own.